`/brief incident [topic]` is the mode of the brief skill in Anthropic's legal plugin (in the knowledge-work-plugins GitHub repository) that produces a rapid briefing on a developing situation. Its report follows a template whose opening lines are:

```
## Incident Brief: [Topic]
**Prepared**: [timestamp]
**Classification**: [severity assessment if determinable]
```

The heading names the topic, the "Prepared" line records a timestamp, and the "Classification" line gives a severity assessment only when one can be determined.